**The Sales plugin for Claude Cowork**

The Sales plugin is a Claude Cowork plugin for sellers. It helps users prospect, craft outreach and build deal strategy faster. It also supports preparing for calls, managing a pipeline and writing personalized messaging that moves deals forward. The plugin ships with ready-made skills, including /call-prep and other deal-cycle skills, and these are meant as a starting point.